A food truck owner reads a report claiming zero expenses and a perfect margin, which he knows is wrong. The same day, a payroll check says he has no staff while an employee list counts some.

Both oddities appear in the Intuit QuickBooks notes of Anthropic's small-business plugin. In the response from `profit_loss_quickbooks_account`, the fields `totalExpenses`, `grossProfit` and `grossProfitMargin` report 0 / 100%. The real figures are in the rows and in `monthlyBreakdown`, so those are what to read.

On payroll, `qbo_payroll_get_company_payroll_readiness` can answer `has_employees: false` while `qbo_payroll_get_employees` returns a `total_count` for the same company. The plugin tells Claude to read both answers, report both, and stage nothing while readiness says not ready. The notes label the first problem Trap 2 and the second Trap 7.